**Do I need to write my own file-reading tools?**

*With the raw Messages API I wrote a `tool_use` loop and custom file tools. Same chore in the Claude Agent SDK for Python?*

No. Setting `cwd` and `allowed_tools` in `ClaudeAgentOptions` replaces them. In the Claude Cookbook vulnerability detection agent (April 22, 2026), Claude Code's built-in `Read`, `Grep` and `Glob` tools, scoped to the target directory, are the find agent's whole scaffold:

```python
find_options = ClaudeAgentOptions(
    model=MODEL_NAME,
    cwd=str(TARGET_DIR),
    system_prompt={"type": "preset", "preset": "claude_code", "append": ENGAGEMENT_CONTEXT},
    allowed_tools=["Read", "Grep", "Glob"],
    disallowed_tools=["Bash"],
)
```

`TARGET_DIR` holds the code, `MODEL_NAME` is `"claude-opus-4-7"`, and `ENGAGEMENT_CONTEXT` states the authorized scope. One `query()` call then runs the explore-read-reason loop. Add `"Bash"` for compiling and confirming crashes only inside a locked-down container.